The error log of an insurance-claims chat is empty, but adjusters returning to a claim sometimes wait longer than they did before the team began sending only new messages to the Claude API.

A clean log proves little here. The app uses a message thread, which lets each call after a conversation's first send only its new messages; such a call is a continue. A thread can fail silently. When a continue can't go on, the whole conversation is sent again, which is slower than using no thread at all. An SDK helper may do that resend, or drop the thread, with no error reaching the application code.

The team should look at request sizes instead of exceptions, counting large requests after each conversation's first. It is also worth comparing the adjusters' pauses with how long a thread lasts, since threads suit gaps shorter than that.